**What to return when Claude manages browser tabs**

An application implementing the Claude API's browser use toolset cannot format every member's result identically. For the members that manage tabs, the `tool_result` (the block reporting a tool's outcome to Claude) carries neither text nor images. It holds just one kind of content, a `browser_state` block. Other browser use members return `text` and `image` content, to which at most one `browser_state` block can be added.